After you register your own encryption key on Claude Platform on AWS, validation happens at the moment you attach the key to a workspace. With Claude Models on Google Cloud (Anthropic managed), you create the key entry, then verify and attach it by following the CMEK setup for Google Cloud KMS. Getting, listing, updating and deleting keys work on both clouds. CMEK means customer-managed encryption keys, which the Admin API handles through its external key endpoints at `/v1/organizations/external_keys`.